Recordings in Zoom Contact Center can be removed through four APIs: one deletes a single recording, and the others delete engagement recordings, queue recordings or a user's recordings. The Zoom plugin for Claude (in anthropics/knowledge-work-plugins) groups these four, and nothing else, under one classic OAuth scope in its `classic-scopes.md` reference. Although that scope's description speaks of managing all contact center recording information, its associated APIs are deletions only. The scope is `contact_center_recording:write:admin`.